Eight fields describe each item on a deal's closing checklist: `id`, `item`, `category`, `responsible`, `due`, `status`, `blocking` and `source`. Items are grouped into lists such as `conditions_precedent`, numbered like CP-001, and `closing_deliverables`, numbered like CD-001. Above the lists sit fields for the whole deal:

```yaml
deal_code: "Project Falcon"
target_close: [DATE]
signing_date: [DATE]
last_updated: [DATE]
```

This is the template used by the closing-checklist skill of the corporate-legal plugin in Anthropic's claude-for-legal repository, which saves one such file per deal at `~/.claude/plugins/config/claude-for-legal/corporate-legal/deals/[code]/closing-checklist.yaml`.